`Primary`, `Danger` and `Default` are the three values of the `style` property on a button in a Zoom Team Chat `actions` component, the message card component that shows clickable buttons. According to the Zoom plugin's message card reference in Anthropic's knowledge-work-plugins repository, `Primary` produces a blue button, `Danger` produces a red one, and `Default` produces a gray one.

```javascript
{
  "type": "actions",
  "items": [
    { "text": "Approve", "value": "approve_500", "style": "Primary" },
    { "text": "Reject", "value": "reject_500", "style": "Danger" },
    { "text": "View Details", "value": "details_500", "style": "Default" }
  ]
}
```